A session in Claude Managed Agents is one running agent instance that holds conversation history and sandbox state. Sessions can resume from their checkpoint, but only until the session's sandbox is 30 days old. The period is counted from the creation of the sandbox, which is the sandboxed Linux container where the session's work is executed.